An approved team that uses Claude Platform on AWS, Claude Platform on Google Cloud, Microsoft Foundry, or a third-party platform still has to activate its tier. It logs in to Anthropic's Verification Portal, which is also where any further AWS, Google Cloud, or Azure accounts get linked. The team then opens the Cyber Verification Program (CVP) page and switches on its tier, such as Defense Access, under "Access on linked accounts."